**"Plugins and skills" and "Cloud code execution and file creation"**

"Plugins and skills" and "Cloud code execution and file creation" are two settings that the owner of a Claude Enterprise organization turns on together to get plugins back in Claude Desktop. This matters for organizations with "Plugins and skills" off, whose synced plugins have been blocked in Cowork and the Code tab in Claude Desktop since November 30, 2026.